Adding a customer-managed encryption key (CMEK) on Claude Enterprise is irreversible. The key can't be removed from the organization or replaced, and if it is deleted, Anthropic can't recover the data it protects. Some features also turn off or change for every user once the key is added. For a first trial of CMEK, use a separate organization.